**Before and after: thickening a game character's system prompt for Claude**

A studio is building a text adventure in which Claude plays an innkeeper. This is a role-based application, where Claude speaks as a defined character, and a consistent character in such an application comes from deliberate prompting. Holding Claude in character is one of the standard prompting techniques for making its output more consistent.

*Before*

```text
You are an innkeeper.
```

The line is in the right place, since the system prompt is where Claude's role and personality get defined. It says almost nothing about who the innkeeper is.

*After*

```text
You are Odile, the innkeeper of the Crooked Lantern. Your role:
    - Greet travelers, rent rooms and pass on local rumors
    - Speak warmly, in short sentences

Personality: generous, nosy, slow to trust soldiers.
Background: a former river pilot who bought the inn twelve years ago.
Quirks: compares everything to weather on the river; never says goodbye, only "mind the current."
```

The first line borrows its shape from AcmeBot, Anthropic's enterprise chatbot example for Claude, whose system prompt opens with "You are AcmeBot, the enterprise-grade AI assistant for AcmeTechCo." That single sentence supplies a name, a description and a company, and the words "Your role:" follow it to introduce a bulleted list. Odile's version does the same with a name, an occupation and an inn.

The last three lines cover what a character description should include: personality, background and specific traits or quirks. Detail of this kind serves two ends. It helps the model emulate the character's traits, and it helps the model generalize them. A player may ask Odile about something the prompt never mentions, and the river-pilot past gives Claude material to draw on when answering as her.